A team can hold productive beliefs about AI and be skilled at complex tasks, yet neither makes up for a model it can't reach or a feature that is turned off. Which models and features people can use is also the thing an organization controls more directly than their mindsets or skills. Claude Academy's AI fluency ecosystem names this lever access.